Between client visits, a bookkeeper who runs her own practice has a few minutes to review prospects. A bare list of names is little use to her, since she also needs to know what each person did last and what to do about it.

The happy-path example of the lead-triage skill in Anthropic's Small Business plugin shows what a ranked entry contains. It gives the contact's name, company and numeric score, then the last activity with its age in days and its type, such as email reply, site visit or email open. A short note follows on context such as lead age or fit with the ideal customer profile (ICP), along with a recommended next step. One sample entry reads:

```
3. Priya Nair · BuildFast · Score: 51
   Last activity: 9 days ago (email open)
   Opened the intro email, no reply. 18 days old — approaching stale. One
   more value-add touch (ROI one-pager) before deprioritizing.
```